**"Reimplementing the app" in an eval script**

"Reimplementing the app" describes an eval script that constructs its own Claude API call from scratch. The copy drifts away from production behavior without any warning, so the scores measure the wrong thing. The rule that prevents this concerns the runner, the component that feeds each test input to the Claude-powered application: it must invoke the application's actual entry point, the same one production uses.